**We're rebranding and moving our Google Workspace to a new email domain. I figured we'd just update the addresses on everyone's Claude accounts afterward. Any catch?**

That plan won't work, because the email address on an existing Claude account can't be changed. With Google Workspace single sign-on (SSO), Google sends the address from your Claude SAML app's `email` attribute at each sign-in, and that address determines which Claude account the person lands in. If Google begins sending the new addresses, users end up in new, empty accounts.

The fix is to have Google keep sending Claude the current addresses through a custom user attribute. That doesn't work with Google directory sync (SCIM); there, keep the old domain as the primary email and add the new one as an alias.